**Format of the `ANTHROPIC_API_KEY` line in `.env`**

The `ANTHROPIC_API_KEY` entry in the `.env` file of Anthropic's Agent SDK workshop (anthropics/agent-sdk-workshop, Python) gives the agents their API key. The line must have exactly this form, without quotes and without trailing spaces:

```
ANTHROPIC_API_KEY=sk-ant-...
```

If the line departs from that form, the agent can report "ANTHROPIC_API_KEY is not set" even though the file exists. Running `./workshop check` verifies the result after an edit.